Ten million input tokens and one million output tokens come to $60 USD at rates of $4 per MTok (million tokens) of input and $20 per MTok of output. Those were the prices Anthropic set on December 21, 2026, for its new model aimed at knowledge work and agentic coding that runs for a long time: Claude Opus 5.6, requested as `claude-opus-5-6`. Cost is not the only thing to confirm. Without eligibility for zero data retention (ZDR) on this model, 30-day retention is mandatory, so ZDR users and cloud platform users should verify that they satisfy the requirement.